With one afternoon to clear the doubtful answers in a diligence review, a deal lawyer would rather not hunt through the whole grid for them. The `Flags` sheet collects them. It is the second sheet of the workbook defined by the Excel Output Spec of the tabular-review skill, in Anthropic's corporate-legal plugin (repository anthropics/claude-for-legal).

The sheet has one row for each cell flagged `unclear` or `needs_review`. Its columns are Document, Column, State, Value (if any), Quote, Location and Note. The spec calls it the verification work queue and says to sort it by column, so the reviewer can batch similar judgments. In practice the lawyer meets all flagged answers to one question together before moving on to the next question.